**Q: Can the Ruby Foundry client sign in with Microsoft Entra ID rather than an API key? Anything to watch out for?**

It can. Give the Anthropic Ruby SDK's `Anthropic::FoundryClient`, the client for Claude in Microsoft Foundry, an `azure_ad_token_provider` instead of an API key. The value is a callable that returns an access token for the `Anthropic::FoundryClient::ENTRA_ID_SCOPE` scope:

```ruby
anthropic = Anthropic::FoundryClient.new(
  resource: "example-resource",
  azure_ad_token_provider: -> { fetch_entra_id_token(scope: Anthropic::FoundryClient::ENTRA_ID_SCOPE) }
)
```

Here `fetch_entra_id_token` stands for the code that obtains your token. The thing to watch is how often the callable runs: the client calls it on every attempt, retries included. It should cache the token and keep returning it until the token is close to expiry.